**Q: My app has to run its own processing on raw video frames. The Zoom Video SDK UI Toolkit is still the right starting point, isn't it?**

No. Needing access to raw video or audio data for processing is one of four cases in which the pre-built video UI guide, part of the partner-built Zoom plugin for Claude, says to skip the UI Toolkit and use the raw Zoom Video SDK instead. The other three are a project that needs complete custom control of the UI, one that builds non-standard video experiences, and one that wants a custom rendering pipeline. The UI Toolkit is Zoom's collection of ready-made video interface components, and the guide recommends it for teams that want standard features such as chat, share, participants and settings.